**`items.auth`**

`items.auth` is the attribute that holds a credential's authentication configuration in the results of `anthropic_beta_vault_credentials`, the data source of the public beta Anthropic Terraform provider that lists a vault's credentials. It contains three nested attributes, all read-only: `environment_variable`, `mcp_oauth` and `static_bearer`. Each of the three has its own nested schema.

```text
items.auth.environment_variable
items.auth.mcp_oauth
items.auth.static_bearer
```